A pest-control scheduling company named one of its agent's custom tools `ant__report`, for logging ant infestations. Now an update meant to let the agent process service records in bulk won't go through. In Claude Managed Agents (beta), an agent that has a custom tool named `ant__...` accepts only an update that sends `tools` with no `ant__` name. An `agents.update()` carrying just the `multiagent_20261001` block that enables dynamic workflows doesn't meet that condition. The fix is to rename or remove the tool in the same update that turns workflows on. The developer sends `tools` with the tool renamed, say to `infestation_report`, alongside the `multiagent` block. The name matters for sessions as well: a new session whose agent has such a tool is refused with a 400, while existing sessions go on.